**Diagnosing a fuller window or an invalidated cache**

Two symptoms can prompt an investigation in a Claude API application: the context window fills more than the developer planned for, or the prompt cache is invalidated after a change. If the application uses thinking, that feature belongs on the list of things to examine in either case. It takes up room in the context window according to documented rules, and some changes cause the prompt cache to be invalidated. Claude Platform covers the two effects together as thinking context and caching.